Desktop, mobile and CLI apps are examples of apps that wait for a sign-in's result, and Sign in with Claude (Claude Platform, beta) carries a warning for that whole category. The sign-in has to be completed on the device where the waiting app runs. If it finishes anywhere else, a different person can be signed in as the app's user.